A developer on a permit-filing agent wrote her own check that a file path starts with the right folder name before Claude attaches it. She then noticed that a symbolic link inside the folder could point to a file anywhere on the machine and still pass.

The browser toolset, in beta in the Anthropic Python and TypeScript SDKs, handles this through a file policy: `BetaLocalFilePolicy` in Python, `BetaNodeFilePolicy` in TypeScript. The policy lists upload roots, the directories that uploads may come from. The SDK resolves each upload path, following symlinks, and refuses any path outside those roots.

```python
from anthropic.tools.browser import BetaLocalFilePolicy

policy = BetaLocalFilePolicy(
    upload_roots=["/task/uploads"],
    download_dir="/task/downloads",
    expose_download_paths=False,
)
```

With this passed as `file_policy`, a link in `/task/uploads` that resolves outside the folder is refused. The check protects only a browser that shares the SDK process's filesystem.